Mirage is a video company with two products, according to its entry in Anthropic's "Powered by Claude" directory, a curated list of businesses that use Claude. Captions is for generating and editing short-form videos, and Mirage Studio is for scaling video production. The entry describes both products as powered by Mirage's own foundation models. Mirage is categorized under Creative content.